Asking what actually needs to change points to the right Claude thinking control. If users simply should not see the reasoning text, the fix is `display` set to `"omitted"`. If responses cost too much or arrive too slowly, lowering effort helps while leaving Claude able to think when an unusually hard request comes in. Removing reasoning altogether is reserved for fewer situations, works only on models that allow it, and is done on the Messages API with `thinking.type`.